"Add a fourth slide" is a follow-up to a presentation made with Agent Skills, and in the Anthropic Go SDK its request has four ingredients. It carries the skills list from the first request, the same code execution tool, and a three-part history: original user message, `response.ToParam()`, new user message. The last ingredient is the earlier container's id, non-empty, assigned to `OfContainers.ID`.

```go
next.Container = anthropic.MessageCreateParamsContainerUnion{
    OfContainers: &anthropic.ContainerParams{Skills: skills},
}
next.Tools = []anthropic.ToolUnionParam{
    {OfCodeExecutionTool20260521: &anthropic.CodeExecutionTool20260521Param{}},
}
next.Messages = []anthropic.MessageParam{
    anthropic.NewUserMessage(anthropic.NewTextBlock("Create a 3-slide presentation on X")),
    response.ToParam(),
    anthropic.NewUserMessage(anthropic.NewTextBlock("Add a fourth slide")),
}
if response.Container.ID != "" {
    next.Container.OfContainers.ID = anthropic.String(response.Container.ID)
}
```